The Duvo plugin for Claude, which connects a Duvo workspace, lists tools for connections, credentials and integrations. These include `createConnection`, `createCredential` and `createCustomIntegration`, and a pair with OAuth in their names, `authorizeMcpOAuth` and `checkMcpOAuth`. A separate set concerns revisions: `attachRevisionIntegrations`, `attachRevisionLogin` and `attachRevisionSecret`.